Creating or updating a vault or vault credential from a `limited` Claude Managed Agents sandbox can fail with a 403. Restricted Claude API calls that fail with 400, other than redeeming a fallback credit or validating an `mcp_oauth` credential, form a second group. Both groups share the same opening text, so the status code distinguishes them:

```text
Requests sent from a sandbox with restricted network access are not allowed to use this endpoint.
```

In either case the call should run outside the sandbox. Managed Agents is in beta with the header `managed-agents-2026-04-01`.